Custom manifest deployment installs Claude for Word for multiple users when the Office Store is disabled. After downloading https://pivot.claude.ai/manifest-word.xml to a secure location, an IT administrator follows these steps:

1. Sign in at https://admin.microsoft.com and open Settings, Integrated apps.
2. Select "Upload custom apps", choose "Office Add-in", then "I have a manifest file on this device", and upload the manifest.
3. Assign the entire organization, specific users, specific groups, or just yourself for admin testing.
4. Review the settings and select "Deploy".